**Seven YouTube creator tasks and the components that handle them**

Auditing a channel falls to `vidiq-channel-audit`, studying viewer comments to `vidiq-comment-insights`, and reviewing a competitor watchlist to `vidiq-competitor-watchlist`. Setup and troubleshooting belong to `vidiq-get-started`. A fresh upload is assessed by `vidiq-new-upload-review`, while ideas for the next video are ranked by `vidiq-next-video-planner`. Research, request routing, media jobs and authorized account changes go to `vidiq-mcp-specialist`. Together these seven are the listed contents of the vidIQ plugin for Claude.